**Does meta-budget-bid-review only tell me whether I'll overspend this month?**

No, pacing is just one part of it. The `meta-budget-bid-review` skill in the Meta Ads Skills by PaidSync.ai plugin reviews Meta budgets and bid strategies together. It does check month-end pacing against the monthly budget, but it also looks at campaign or ad set budgets, how the budget is spread compared with results, the bid strategy, and cost or ROAS (return on ad spend) goals. The plugin is listed on the Claude marketplace and covers Facebook and Instagram ads.